**Q: I denied a connector request by mistake. Can't I just call approve now to reverse it?**

No. Once a Connector Request is `denied` and no member is waiting on it, the Admin API's Approve Connector Request endpoint (`POST /v1/organizations/connector_requests/{directory_connector_id}/approve`) returns HTTP 400 with error code `connector_request_denied`. The call is accepted only while the request is `pending` or `approved`, because enabling a connector with nobody waiting would leave the status `denied`.

You have two ways forward. Enable the connector in claude.ai's settings, or remove any Connector Request Block (the block that stops members from asking for the connector) and approve after a member asks again.

This applies to the Connectors API, a beta for Claude Enterprise organizations without HIPAA readiness enabled. Requests need the header `anthropic-beta: ce-connectors-2026-09-16`.